**Watching edits build up while Claude Code works**

To follow the changes Claude is making without losing sight of the conversation, you can place them side by side: the conversation stays in view and a panel next to it shows the changes as they pile up. In the Claude Code CLI's fullscreen rendering, which is a research preview, this view is the diff panel, and you open it by running `/diff`.